**Briefing: what sets Zoom's User OAuth flow apart**

**Subject.** Zoom supports four OAuth 2.0 flows: Server-to-Server (S2S) OAuth, User OAuth, Device Flow and Chatbot. This briefing draws on the comparison in the OAuth flows guide of the Zoom plugin, a partner-built Claude plugin in Anthropic's knowledge-work-plugins repository.

**User involvement.** User OAuth is the flow in which the user acts in a browser. Device Flow involves the user as well, but on a separate device. S2S OAuth and the Chatbot flow run with no user interaction.

**Features found only in User OAuth.** Three rows of the guide's comparison single this flow out, each with a different strength:

- A redirect URI is required. The other three flows do not need one.
- PKCE, which stands for Proof Key for Code Exchange, is optional. The guide marks it as not applicable to S2S OAuth, Device Flow and Chatbot.
- The state parameter is recommended. It too is marked as not applicable to the other three flows.

Device Flow shares user involvement with User OAuth but none of these three features: it needs no redirect URI, and neither PKCE nor the state parameter applies to it.

**Standards.** According to the guide, Zoom OAuth follows three RFCs. RFC 6749 is the OAuth 2.0 Authorization Framework. RFC 7636 is PKCE, the optional feature listed above. RFC 8628 is the Device Authorization Grant.